Langfuse and LangSmith are two separate partner platforms with similar names, and both can receive OpenTelemetry traces from the Claude API and the Anthropic SDK. Langfuse is an open-source platform for agent observability and evaluation. LangSmith is an agent engineering platform. A trace is the full record of one request through a system, and it travels to either product over the OpenTelemetry Protocol (OTLP).